An answer of $125 versus a correct $63.64 shows how far a simple mean of group means can miss when groups are unequal in size. The illustrative figures are 100 users averaging $50 and 10 users averaging $200. Adding the two averages and halving gives $125, while weighting by size gives (100*$50 + 10*$200) / 110 = $63.64. The rule that follows is to aggregate from raw data every time and never average averages that were already computed. This is the "average of averages" pitfall in `/validate-data`, a skill in the data plugin of Anthropic's knowledge-work-plugins repository.